# Worked example: one gateway, several Claude Code versions

A team routes Claude Code through an LLM gateway that forwards upstream errors unmodified. Four developers report `400` errors that colleagues on the same gateway never see. Claude Code can retry by itself with a rejected capability removed or changed, but several of those retries arrived in specific versions, so the operator compares each report with the installed version.

**Ana, on a version before v2.1.121,** sees `thinking.type.enabled is not supported`. Those versions did not retry. From v2.1.121, a `400` saying `enabled` or `adaptive` isn't supported prompts one retry with the other type. The `thinking` field stays, and requests to that model keep the switched type until Claude Code exits. Ana upgrades.

**Ben, on a version before v2.1.280,** sees `Input tag 'advisor_20260301'`, meaning the advisor entry in `tools` was refused as an unrecognized tool type. From v2.1.280, a `400` or `422` naming the type after `Input tag` leads to one retry without that entry and its `anthropic-beta` value, and later requests omit them. Ben upgrades.

**Chen, on a version before v2.1.304,** sees `context_management: Extra inputs are not permitted`. From v2.1.304, Claude Code recognizes messages like this one, resends once without the field and its beta value, and leaves them out afterward. Chen upgrades.

**Dara, on v2.1.310,** sees `Unexpected value(s)` listing `effort-2025-11-24` for the `anthropic-beta` header. Her version supports that retry, yet the error persists. Her environment contains:

```bash
ANTHROPIC_BETAS=effort-2025-11-24
```

With the value listed there, Claude Code keeps sending it and the upstream keeps rejecting it. Dara removes the entry.